The WPF flow in the Zoom plugin's Video SDK Windows guide, from Anthropic's knowledge-work-plugins repository, is the same as the WinForms flow apart from two layers. The C# interop layer receives a Bitmap from the C++/CLI wrapper, converts it to a BitmapSource by PNG stream or WriteableBitmap, calls `Freeze()` for cross-thread safety, and fires a WPF-compatible event. In `MainWindow`, on the UI thread, `OnPreviewVideoReceived` receives the BitmapSource, checks `Dispatcher.CheckAccess()`, and sets `Image.Source`.